Priya, a warehouse supervisor, has twelve months of shipment counts and can't see the trend in a column of numbers. Her habit is to ask Claude for an explanation in words and then open another program to draw the picture.

The second program isn't needed for this. In the unified Claude experience, where chat and Claude Cowork share one conversation, Claude can build charts, diagrams, and interactive visuals right in the conversation. Priya attaches her numbers and asks for a chart of shipments by month. Later she describes how a returned parcel moves through the warehouse and asks for a diagram of the steps. Both appear in the conversation she is already in.

Unified Claude is available on Pro, Max, and Ultra plans on web, desktop, and mobile, and on Team and Enterprise plans where **Chat and Cowork unified** is turned on.